**Why submodule or LFS content is missing from a marketplace plugin**

If part of a plugin is attached as a git submodule or stored in Git Large File Storage (LFS), Claude Desktop on 3P won't retrieve it from a git-hosted plugin marketplace, because the app fetches neither kind of content. The working layout is to commit all of the plugin's files as regular files and to give each plugin a separate folder in the repository, for example `plugins/expense-policy`.